**Half-built modules at the end of every session**

An agriculture startup has Claude writing an irrigation scheduler too large for one context window. Sessions keep ending with several modules partly done and a pile of changes never committed.

For very long tasks, prompt Claude to complete components efficiently before moving on. Anthropic's sample prompt for current Claude models asks for a clear plan, encourages full use of the output context, and warns about uncommitted work:

```text
This is a very long task, so it may be beneficial to plan out your work clearly. It's
encouraged to spend your entire output context working on the task - just make sure you
don't run out of context with significant uncommitted work. Continue working
systematically until you have completed this task.
```

The permission and the caution belong together: Claude may spend the whole output context, provided that significant work is committed before space runs out.